A measured number is the evidence to give when a specific idea for cutting Claude API latency cannot reach the place where the time is spent. The order matters: the person's idea is tried first, and nobody steers them off it or substitutes a full optimization procedure. If the wait turns out to sit in a part of the task that the idea does not touch, a measurement shows this. An unsupported assertion that the idea misses the real delay is not a substitute for that figure.